**Q: My wifi died halfway through a long Claude managed agent session. Are the events from that gap gone for good?**

They aren't. With managed agents on Claude Platform, Anthropic runs the agent loop, and the event history of a session (a single run of the agent) is stored on the server. After a dropped connection, recover in three steps:

1. Open a new event stream for the session.
2. List the session's past events to see what you missed.
3. Skip any live event that the list already returned, so you don't handle it twice.

Reopening the stream alone won't fill the gap, because a stream only delivers events that occur after it opens. The list of past events supplies the rest.